**Q: New to the Compliance API here. If someone changes where our organization's inference is allowed to run, what does the activity feed record?**

GET `/v1/compliance/activities` returns an `org_data_residency_updated` activity, meaning the organization's inference data residency settings were updated. The details sit in its optional `updates` array. Each object in that array has a `type` naming the setting that changed: `"allowed_inference_geos"`, `"default_inference_geo"` or `"unspecified"`. It can also hold `previous_value` and `current_value`, optional strings (or null) with the setting's value immediately before and immediately after the change. Since `updates` is a list, loop over its entries and compare the two values in each one to see what moved.